**Q: My task feels too free-form to grade automatically. Am I stuck reading every Claude response myself?**

Not necessarily. The Claude Cookbook recipe "Building evals" (March 3, 2024) notes that clever design is often all that lies between you and an automatable eval. It recommends structuring questions so that grading can be automated, with one condition: the restructured questions must stay true to the task.

Reformatting questions into multiple choice is a common tactic. Once the response is one option from a fixed set, Python code can compare it with the golden answer, the expected correct response. The recipe's exact-match grader is two lines:

```python
def grade_completion(output, golden_answer):
    return output == golden_answer
```

Code-based grading like this is fast and highly reliable, though many evaluations don't allow for it.